**Remove marketplace** is an option on the **Marketplaces** tab of Claude Code's `/plugin` panel. Its effect can reach beyond the marketplace itself, since removing a marketplace can uninstall the plugins you installed from it. The option lists those plugins before you confirm, so you can read the list and decide whether to go ahead.